**Claude Desktop on 3P has no mobile or web app**

Claude Desktop on 3P, the Claude desktop app configured to use a third-party cloud provider, runs only as a desktop application on macOS and Windows, with Linux in beta. It includes neither the Claude mobile apps nor claude.ai in a browser. An organization migrating from Claude Enterprise should list everyone who relies on those, for example executives who work from a phone or tablet, and decide whether those people keep their Claude Enterprise seats.